A user removed from a meeting cannot rejoin and has to contact the host; the Zoom Meeting SDK for Web signals this with `3009` BE_REMOVED. If the meeting hasn't started, the options are waiting for the host or using "join before host" (`3008` MEETING_NOT_START). Someone already in another meeting must leave it first (`3005` ANOTHER_MEETING_RUNNING). Starting as a non-host requires the host's ZAK token (`3003` ERROR_NOT_HOST). A nonexistent meeting calls for verifying the meeting number (`3001` ERROR_NOT_EXIST, alternate `3610`). These fixes come from the error-code reference in the Zoom plugin for Claude.